Engineers at a small prototyping firm want to drop in a picture of a part and learn what it should be made of. Their developer, Anneke, began with one prompt asking Claude to choose between metal, polymer, ceramic, composite, elastomer, or wood.

A material designer application like this is a natural case for a parallelization workflow, which splits a task into specialized requests, runs them at the same time, and combines the results. Anneke sends the same image to Claude in parallel requests. One analyzes suitability for metal, another evaluates polymer options, a third considers ceramic materials, and so on for each type. Each prompt includes criteria relevant to its material, such as strength requirements, temperature resistance, or manufacturing constraints. A final request compares the analyses and gives the material recommendation.